Major and minor deviations are the two classes of protocol deviation in the clinical-trial-protocol skill from Anthropic's life-sciences repository. A major deviation affects participant safety, rights or welfare, or affects data integrity or study results. Its examples are enrolling an ineligible participant, administering the wrong dose, failing to obtain informed consent, and failing to report a serious adverse event (SAE). A minor deviation does not affect safety, rights or data integrity; examples are a visit outside its window, if clinically acceptable, and a minor documentation error.